**What the `init_script` SHA-256 digest is for**

The SHA-256 digest on the `init_script` entry of an `environment_updated` activity, exposed as `previous_sha256` and `current_sha256` in the Claude Compliance API, serves two auditing purposes. It lets an auditor match an event to the environment's live init script, which Claude Code calls the setup script. It also reveals a swap to a different script of the same length. Both checks work from the digest alone, since the script itself is never recorded.